Elena's parser for a travel-booking agent's memory listing ran without trouble until a colleague changed the request to show only one folder level. Now some entries in the response do not look like the saved notes her code expects.

In List Memories, a beta Claude API endpoint on Amazon Bedrock, the `data` array holds one page of results, and it can contain two kinds of item. One is the `memory` object. The other is the `memory_prefix` rollup marker, which appears when the `depth` query parameter was set: with `depth=1`, memories deeper than the direct children are grouped into these markers. Elena's code has to handle both kinds.

Ordering matters to her too. Items arrive in a stable order that the server defines, so if her interface needs an alphabetical list, she sorts the items herself.